**Q: Got `session.status_terminated` on a Claude Managed Agents stream. Keep listening or bail?**

Bail. That event ends your client's event loop for the session, which is a single run of the agent. Claude Managed Agents runtime code has two break conditions, and it needs both:

1. `session.status_terminated` arrives.
2. `session.status_idle` arrives with a `stop_reason` other than `requires_action`.

The first condition needs nothing beyond the event type. The second requires looking at `stop_reason`, because an idle event carrying `requires_action` means the loop should continue. If you implement only the terminated branch, your code misses the exit for sessions that go idle with a terminal `stop_reason` or with `budget_reached`.